# Kubernetes and Docker Compose compared: diagnosing self-hosted Claude Managed Agents

Teams with access to self-hosted Claude Managed Agents, which is requested from an Anthropic account team, can run it on Kubernetes or Docker Compose. On both, diagnosis opens by confirming that the latest release is running, unless an upgrade or a rollback is in progress. Both also offer the same pair of logs: a migration log for the database schema change that happens before the servers start, and a server log for what follows.

| Task | Kubernetes | Docker Compose |
|---|---|---|
| Where to work | The `cma-server` namespace | The directory that holds `docker-compose.yml` |
| Preparation | Set `$server` to the Deployment name | Change to that directory |
| Reading logs | One command per log | One command for both |

Compose prints the two logs together:

```bash
docker compose logs migrate cma-server
```

Kubernetes first needs the name of the Deployment labeled `anthropic.com/role=server`:

```bash
server=$(kubectl -n cma-server get deployment -l anthropic.com/role=server -o jsonpath='{.items[*].metadata.name}')
echo "$server"
kubectl -n cma-server logs job/$server-migrate
kubectl -n cma-server logs -l anthropic.com/role=server --prefix --tail=20
```

If no name is printed, verify that `kubectl` targets the intended cluster. The final command shows the end of each server's log, and `--tail=-1` widens it to the full log.

Suppose a log reports `'server' has invalid keys: {setting}`. The release being started doesn't have that setting, so it is deleted and the same command is run again. On Kubernetes, look for it under `server.config` in the server values file.